**`is_enabled` is `false` on our organization's spend limit in the Claude API. Did we lose the amount we configured?**

The amount is safe. On a `spend_limit` object, `is_enabled` is `false` in one case only: it is the `organization` limit and extra usage is switched off for the organization. The `amount` is kept during that time and applies again once extra usage is switched back on. The field is read-only, so it reports that state and cannot be written to change it. Every other limit, such as a member's per-user limit, always shows `is_enabled` as `true`, which means the field tells you nothing about those limits.